`claude_project_document_bulk_deletion_audit_truncated` and `claude_project_file_bulk_deletion_audit_truncated` concern failed bulk deletes in Claude projects, the first for documents and the second for files. Each is recorded in the Compliance API feed (`GET /v1/compliance/activities`) when the bulk request failed and more items had been requested than the audit log recorded individually.